# Code review: a subagent logger in the TypeScript Claude Agent SDK

The submitted change tries to log when Claude delegates to a subagent, a separate agent instance that the main agent spawns. It runs on each message streamed from `query()`:

```typescript
const msg = message as any;
for (const block of msg.content ?? []) {
  if (block.type === "tool_use" && block.name === "Task") {
    console.log("Subagent invoked");
  }
}
```

**Wrong path.** `msg.content` is the Python layout. TypeScript's `SDKAssistantMessage` wraps the Claude API message, so read `message.message.content`.

**Incomplete name check.** `tool_use` blocks used `"Task"` before Claude Code v2.1.63, and the `system:init` tools list still shows that name, but current blocks say `"Agent"`. Accept both so that detection works across SDK versions.

**Missing detail.** An Agent tool call states which subagent it invokes in `block.input.subagent_type`, so log that value.

**No attribution of later messages.** Messages from inside a subagent's context have `parent_tool_use_id`. From TypeScript Agent SDK v0.3.292, a subagent's assistant and user messages also have `agent_id`, which equals the `task_id` on that subagent's task events and doesn't change when the subagent is resumed.

Suggested revision:

```typescript
const msg = message as any;
for (const block of msg.message?.content ?? []) {
  if (block.type === "tool_use" && (block.name === "Task" || block.name === "Agent")) {
    console.log(`Subagent invoked: ${block.input.subagent_type}`);
  }
}
if (msg.parent_tool_use_id) {
  console.log("  (running inside subagent)");
  if (msg.agent_id) {
    console.log(`  agent_id: ${msg.agent_id}`);
  }
}
```